**Review: monitoring rules for Office agents on Amazon Bedrock**

A team runs Office agents as a direct-provider deployment on Amazon Bedrock and exports traces to a custom OpenTelemetry collector. It proposed these rules, written in plain language:

```text
1. Alert when no file.upload span is seen for a day
2. Group agent.compaction spans by user.email
3. Alert on "exception" events on agent.stream
4. Expect four office_agent.token.usage events per agent.stream span
```

**Rule 1: remove.** The `file.upload` span (CLIENT, one per file, child of `agent.query`) needs Claude.ai sign-in. Bedrock, Google Vertex AI and gateway deployments have no file upload, so the alert would always fire.

**Rule 2: change the key.** The `agent.compaction` span, which records a conversation auto-summarization, copies several root-span attributes so that it can be queried alone, but `user.email` and `user.bucket` are filled only for Claude account users. Group by `session.id`, `agent.surface`, `agent.vendor`, `office.platform` or `office.version`.

**Rule 3: wrong event name.** Span events are timestamped markers, and their names differ by span. `agent.stream` has `first_token`, `stream_complete` and `stream_error`. `agent.compaction` has `compaction_start`, `compaction_complete` and `compaction_error`. The `exception` event belongs to `agent.query` and `file.upload`, and `agent.query` also has `file_upload` (`file_id`, `mime_type`, `content_category`). Match `stream_error` and read `exception.type`, which `exception` and `compaction_error` carry too.

**Rule 4: drop the fixed count.** The event is emitted once per non-zero token type, so a span may not have all of `input`, `output`, `cacheRead` and `cacheCreation`. Sum `token_usage.token_count` by `token_usage.type` and `token_usage.model`. Keep `service.name` as a grouping key: the event mirrors the `*.token.usage` counter of other Anthropic products, which allows cross-product token cost totals in one collector.